**`Markdown` element in a Claude Code mod**

`Markdown` is one of the elements, the building blocks from which a Claude Code mod draws its interface. It formats text the way Claude's replies are formatted, so it suits content that already carries Markdown formatting. The content goes in the `text` prop, not in `children`. This JavaScript call draws a heading, a sentence with bold and inline code, a two-item list and a quote:

```javascript
Markdown({
  text: '## Release notes\n\nThis build has **two** fixes and one `flag`:\n\n- Faster start\n- Fewer prompts\n\n> Quoted text',
})
```